A project-level CLAUDE.md file in Claude Code is meant for preferences that a whole team shares and that are specific to a given codebase. Anthropic's June 18, 2026 article on steering Claude Code advises against writing personal preferences into it. Those belong in local files instead, and the article's example of a personal preference is "always use semantic commit messages."